Two Service names are the input for the last stage of the egress gateway install in self-hosted Claude Managed Agents on Kubernetes, where sandboxes start using the `cma-egress` proxy. List them like this:

```bash
kubectl -n cma-server get svc
```

Expect `cma-server` and `cma-server-egress` on a new install, and use whatever the command prints on yours. Enter both names in a new `gateway` block under `egress` in `cma-values.yaml`. In that file, also switch `egress.mode` to the value `gateway`.